An enterprise skill in Claude Code is stored in `.claude/skills/` inside the managed settings directory. Removing it is a job for an administrator, who deletes the skill's directory from that location. On Linux, an example of the path is:

```
/etc/claude-code/.claude/skills/<skill-name>/
```

This differs from personal and project skills, which users remove from `~/.claude/skills/` or the project's `.claude/skills/`.